Luis, a backend developer, has employees signed in to his Model Context Protocol (MCP) client through the company login, and the client holds an ID Token for each. He is unsure how to get from that token to actual calls against an MCP server.

MCP's Enterprise-Managed Authorization extension defines the remaining steps. The client exchanges its stored ID Token at the enterprise identity provider (IdP) for an Identity Assertion JWT Authorization Grant (ID-JAG), and the IdP evaluates policy before responding. Next, the client sends a token request with the ID-JAG to the MCP Authorization Server, using the `urn:ietf:params:oauth:grant-type:jwt-bearer` grant. That server validates the ID-JAG and returns an MCP access token. Luis's client then calls the MCP Resource Server with the access token and receives responses with data. The client should not redirect the user to the MCP Authorization Server's authorization endpoint.